An `enforcement` value of `{ "type": "disabled" }` in the Claude Admin API's beta IP allowlist response means the organization's allowlist is off, but the list can still be written in that state. A stolen credential can then change the ranges from any address. Whatever it saved takes effect at the moment someone turns the allowlist on in settings. For that reason, review the list's ranges before switching the allowlist on.